# Design note: how inbound controls shape idle notices in Claude Code

In Claude Code v2.1.236 and later, one session can ask another on the same machine for an idle notice, sent once when the watched session exits or ends a turn with nothing queued. Two parties are involved: the asking session and the watched session. Each has inbound controls, the rules that decide whether a cross-session message is delivered, held, or refused. Those controls treat a notice the way they treat a message.

## The baseline

With neither side restricting the exchange, the watched session displays a line reporting that another process wants to be told when it is next idle. Later the asking session displays the notice as a line naming the watched session, possibly with the time its turn ended and a one-line status from that turn. If the asking session is idle at that moment, the notice begins a new turn.

## `hold` reduces the notice

The notice still arrives, with something removed. Which part depends on the side:

- A watched session on `hold` omits the one-line status.
- An asking session on `hold` puts the notice in your transcript and does not pass it to Claude.

## `refuse` stops it entirely

Either side can prevent anything from arriving:

- A watched session on `refuse` discards the request without recording it or replying. The subscription then runs out unanswered after 12 hours.
- An asking session on `refuse` does not subscribe in the first place.

A notice with no status can point to `hold` in the watched session, while total silence is consistent with `refuse` in either one.